At midnight on the last day of each month, a wedding seating-planner app closes a summary of the times Anthropic staff accessed its Claude data. The developer wonders whether that cutoff leaves entries out.

It can. The summary draws on Access Transparency, a record, available through the Compliance API, of access to a customer's data by Anthropic personnel. An Access Transparency event arrives in the Activity Feed within 2 business days of the access it records, so an access on the month's last day may appear after the summary closes. Running the job once 2 business days of the new month have passed avoids the gap.

Scope is the other limit. The record includes only what Access Transparency covers. On Claude Platform it has no record for data in customer-owned storage, the customer-held bucket that Enterprise Frontier Safeguards (EFS, in beta) requires.